One organization id, one user profile ID and one bucket name together determine a 20-character value (digits and a to f) in the role names of an Enterprise Frontier Safeguards (EFS) S3 stack. Get it wrong and Anthropic cannot find the roles. For a bucket with no user profile ID, the Claude Console's value works, as does this shortened bash or zsh command:

```bash
printf %s 'anthropic-efs:<OrganizationId>/<BucketName>' | sha256sum | cut -c1-20
```

A bucket with a user profile ID has no such choice: compute it, hashing `anthropic-efs:<OrganizationId>:<UserProfileId>/<BucketName>`. The result is the `RoleDigest` parameter.